An `agent_toolset_20260401` entry gives a Claude Managed Agents agent the platform's built-in agent toolset. The entry is one object in the `tools` array of the agent creation request, which is sent with the beta header `managed-agents-2026-04-01`. Besides `type`, it accepts an object named `default_config`, for settings shared across the toolset, and an array named `configs`, for settings that target a single tool.

```json
{
  "type": "agent_toolset_20260401",
  "default_config": { "permission_policy": { "type": "auto" } },
  "configs": [
    { "name": "web_fetch", "enabled": false },
    { "name": "web_search", "enabled": false }
  ]
}
```